**Upload File (Claude API, beta Files)**

Upload File is the method in the beta Files group of the Claude API reference that sends a file to the API. Its route is `POST /v1/files`. The request body is form-data rather than JSON, so the call declares `Content-Type: multipart/form-data` and carries the file's bytes in a form part named `file`.

```bash
curl https://api.anthropic.com/v1/files \
    -H 'Content-Type: multipart/form-data' \
    -H 'anthropic-version: 2026-10-21' \
    -H "Authorization: Bearer $ANTHROPIC_API_KEY" \
    -F 'file=@/path/to/file'
```